An on-call engineer named Dev opens an alert that says only "errors elevated" and spends an hour finding out what changed. He wants the evidence gathered before he arrives.

In Stage 6 (Maintain) of the AI-native SDLC playbook, Claude runs as a monitoring agent and writes its diagnosis as `intent.md`, the planning document that restarts the pipeline. The playbook's example shows how specific the Problem section is:

```markdown
## Problem
The 5xx rate on GET /claims/{id}/status read 1.9% at 14:00. The 30-day mean is 0.2%.
Release 4f2c9e1 went out at 13:52. It changes CACHE_SECONDS in StatusPanel.tsx from 60 to 0.
With no cache, every page view reaches claims-core, which allows 50 requests a second (CLAUDE.md).
```

It compares the reading with the baseline, names the release from minutes earlier, and gives the exact code change. Limits come with references: CLAUDE.md for the claims-core rate, and, under Constraints, the panel's spec.md for the allowed staleness of 60 seconds.